**`update.json`: building and sending a Claude Desktop configuration write**

`update.json` is the request body for replacing a Claude Desktop deployment's configuration through the Admin API. The `jq` command builds it from `desktop-config.json`, a saved read of the configuration. It drops `version`, `checksum` and `updated_at`, which a write rejects with `400`, and sets `expected_version` from `version`:

```bash
jq -e 'select(.version != null) | {config, status, group_settings, expected_version: .version}' \
  desktop-config.json > update.json
# Edit update.json, then:
curl -sS --fail-with-body -X POST https://api.anthropic.com/v1/organizations/desktop_config \
  -H "x-api-key: $ANTHROPIC_ADMIN_KEY" \
  -H "anthropic-version: 2023-06-01" \
  -H "content-type: application/json" \
  -d @update.json
```